**The five task statuses in MCP Tasks**

MCP Tasks, the Model Context Protocol extension for long-running requests, gives each task one of five statuses. `working` means the operation is in progress. `input_required` means the server needs client input before continuing, and the requests appear in `inputRequests`. `completed` means the operation finished, with the final output in the `result` field. `failed` means a JSON-RPC error occurred during execution, with details in the `error` field. `cancelled` means the operation was cancelled, although a cancellation request is not always honored.